**If a prospecting job runs every night, wouldn't it keep redoing the same research? How does Anthropic's team avoid that, and does it get any better with use?**

The overnight prospecting skill used by Anthropic's business development team keeps a small memory file and a ledger, which prevent repetitive or duplicative work. Improvement comes from the reps themselves. Each business development rep (BDR) can give feedback on Claude's results, and that feedback goes back into the skill. John Albert, a BDR on the team who wrote about the workflow on August 7, 2026, says this feedback loop is why the workflow becomes increasingly useful over time.